**Q: If my MCP App saves a file in Claude, does it land on the user's device silently, or do they see something first?**

They see a confirmation first. When your MCP App calls `app.downloadFile`, Claude shows a dialog titled **Download file**, or **Download files** when the request contains several files. The dialog lists the files in your request, and the download starts once the user clicks **Download**. For example, a request whose file has the `uri` `file:///shopping-list.csv` produces a **Download file** dialog that lists `shopping-list.csv`. One exception: when Claude refuses a file because its extension is on the blocked list, such as `.exe` or `.js`, it refuses the whole request, no dialog appears, and the result has `isError: true`.